The `<info quarter="...">` tag is the XML wrapper around each extraction displayed in the Claude Cookbook recipe "Using Haiku as a sub-agent" (published March 13, 2024, written in Python). In that recipe, Claude Haiku 5.5 sub-agents, meaning model calls that extract data ahead of a final answer, read Apple's quarterly financial statements. The tag's `quarter` attribute names the quarter that the enclosed report came from, so consecutive blocks stay distinct:

```
<info quarter="Q3">...</info>
<info quarter="Q2">...</info>
```